**The teardown command that erases stored files**

All file contents in a Docker Compose stack's file store disappear if you run `docker compose down -v`, assuming the stack keeps them in its own volume. For self-hosted Claude Managed Agents, that is the arrangement you get when the Files API (preview) is configured with a directory at `/srv/files`, as in this part of `compose.config.yaml`:

```yaml
files:
  store: {backend: directory, directory: {path: /srv/files}}
```

The volume that the command removes is named `files`.